**A Claude Code version that stays old after a package install**

If Claude Code was set up with `winget install Anthropic.ClaudeCode`, it remains on the installed version until the user upgrades it, and it misses newer features and security fixes in the meantime. Running the following command periodically brings them in:

```powershell
winget upgrade Anthropic.ClaudeCode
```

The step is needed because automatic updating is not part of WinGet installations.